**Shipping a Claude Code plugin that starts switched off**

Plugin authors who wanted a Claude Code plugin to stay off until someone ran `claude plugin enable` or enabled it through `/plugin` got that option on May 28, 2026, in version 2.1.154. It did not block automatic enabling when the plugin was a dependency of another enabled plugin. The option went in a marketplace entry or in `plugin.json`, as the field `defaultEnabled` set to `false`:

```json
"defaultEnabled": false
```